Claude Opus 4.5, Opus 4.6, Opus 4.7, Opus 4.8 and Opus 5 all cost $2.50 / MTok (per million tokens) for input and $12.50 / MTok for output on the Message Batches API. Two older Opus models are listed at triple those rates, $7.50 / MTok input and $37.50 / MTok output. They are Claude Opus 4.1, retired except on Claude Models on Google Cloud (Google managed) and Bedrock, and Claude Opus 4, retired except on Claude Models on Google Cloud (Google managed).